The NumbersGame Ramp plugin for Claude, which lets accounting firms read clients' Ramp businesses, has ten search and lookup tools. Four are searches: `ramp_search_bills`, `ramp_search_transactions`, `ramp_search_reimbursements` and `ramp_search_vendors`. Three carry the `ramp_get_` prefix: `ramp_get_bill`, `ramp_get_bill_approvals` and `ramp_get_vendor`. The last three carry `ramp_list_`: `ramp_list_gl_accounts`, `ramp_list_accounting_fields` and `ramp_list_vendor_credits`. The plugin is read-only, so none of them changes anything in Ramp.